The `limit` parameter sets how many items one page holds when listing Workload Identity Federation (WIF) service accounts, federation issuers or federation rules through the Claude Admin API. Values from 1 to 100 are accepted, and omitting the parameter gives 20. Pagination does not apply to the list of a federation rule's workspaces, which returns the full set. This Python SDK call states the default explicitly:

```python
client = anthropic.Anthropic()

issuers = client.organization.federation.issuers.list(limit=20)
```